**Does every champion who changes jobs get dropped into a sequence by the Common Room watchlist skill?**

No. The watchlist skill in the Common Room plugin (anthropics/knowledge-work-plugins) sets the next step by fit rating and customer status. If the champion moved, the fit is Strong and the new company is not a customer, the step is to save both the champion and the new company, then enroll the person in a champion-moved sequence through the contact-actions skill. If the fit is Possible, the champion is saved and added to a segment named "Champions — moved" for review. These are proposed steps, and Claude is told to write only the rows the seller picks and approves.